**Tokens and cost per thread**

*My Managed Agents session has several threads and I'd love to know which one eats the most tokens. Does the list call tell me that, or the cost?*

It shows both. In the example response for List Session Threads (`GET /v1/sessions/{session_id}/threads`, Claude API beta), each thread has its own `usage` object with these fields:

- `input_tokens`, `output_tokens` and `cache_read_input_tokens`
- `cache_creation`, which holds `ephemeral_1h_input_tokens` and `ephemeral_5m_input_tokens`
- `active_seconds`
- `list_cost`, which holds `amount` and `currency`
- `server_tool_use`, which holds `web_fetch_requests` and `web_search_requests`

Take care when parsing `list_cost`, because `amount` is a string and not a number:

```json
"list_cost": {"amount": "2500", "currency": "USD"}
```

Comparing `usage` across the items in `data` shows which thread used the most tokens.